A trainer is preparing a handout for new associates and wants to list exactly what becomes available in Claude once the firm's Thomson Reuters legal assistant is connected. The CoCounsel Legal connector's listing in the Claude marketplace names five tools:

```
start_cocounsel_chat
ask_cocounsel
upload_file
list_cocounsel_files
get_cocounsel_output
```

Four of the names contain `cocounsel`: `start_cocounsel_chat`, `ask_cocounsel`, `list_cocounsel_files`, and `get_cocounsel_output`. The remaining tool is `upload_file`. The trainer can copy the five names into the handout as written. The handout should also say that each associate needs a CoCounsel Legal license, a Thomson Reuters Account, and to have switched to the next generation of CoCounsel. Because the connector is offered as a pilot, it may be modified, suspended, or withdrawn at any time, in whole or in part, without notice.